**For my eval I want per-question token totals and a tool-call count, plus some cap so a run can't loop forever. How does the Cookbook handle that?**

The Claude Cookbook's agentic search harness does it in `sample()`, a Python function that runs one question through the Messages API with `claude-sonnet-5-5`. It loops for at most `max_turns` calls, 100 by default in that code, and updates its counters after each response:

```python
usage["input_tokens"] += response.usage.input_tokens
usage["output_tokens"] += response.usage.output_tokens
usage["cache_read_input_tokens"] += (
    getattr(response.usage, "cache_read_input_tokens", 0) or 0
)
tool_calls += sum(
    1 for b in response.content if getattr(b, "type", "") == "server_tool_use"
)
```

Three fields from each response's `usage` are summed across turns. Tool calls are tallied by counting content blocks of type `server_tool_use`. If the turn limit is reached without an `end_turn`, the function raises a `RuntimeError`.